The 2026 State of AI Agents Report, from Anthropic, divides the 57% of organizations using multi-step AI agents into three groups by scope. The largest group, 29%, ran multi-step workflows inside a single department. Another 16% ran them across functions or as end-to-end processes. The remaining 12% had agents that performed multi-step workflows and operated autonomously on complex tasks with limited human oversight.